"Building effective human-agent teams" is a Claude Academy course, and it is in beta. It explores the benefits of moving from single-player AI to multiplayer AI, and it teaches how to prepare a team for that shift. The course is listed among the AI Fluency courses that Anthropic's education team offers for free at academy.claude.com.